**Attaching a workspace to a service account, and checking which are attached**

To see which workspaces a service account has in the Claude API, send a **GET** to `/v1/organizations/service_accounts/{service_account_id}/workspaces`. To give it another workspace, send a **POST** to that very path. Admin API keys are rejected in both cases, so the request must present an OAuth access token scoped to `org:admin`. In the beta Service Accounts reference these appear as List Workspaces For Service Account and Add Workspace To Service Account.